**Q: Which Anthropic embedding model should I call? I assumed there was one alongside the Claude models, but I can't find its name.**

You can't find it because there isn't one: Anthropic does not offer its own embedding model. To get embeddings, which are numerical representations of text used to measure semantic similarity, you go to a separate provider.

Anthropic's embeddings guide walks through Voyage AI by MongoDB, a provider with a wide variety of models and capabilities. Voyage AI is presented there as one option, and you aren't required to pick it. Anthropic's advice is to assess a variety of embeddings vendors and choose whichever fits your specific use case best. If you do try Voyage AI, its catalog covers general-purpose, multimodal, contextualized, and domain-specific embedding models, plus rerankers.